**Reading the prompt Claude Opus 5.5 runs with in the Claude apps**

A developer who chats with Claude Opus 5.5 on claude.ai or in one of the Claude apps may want to see which system prompt the model uses there. Anthropic makes that text public. To find it, open the release notes for Claude Platform and go to the system prompt entry for Claude Opus 5.5, located at https://platform.claude.com/docs/en/release-notes/system-prompts/claude-opus-5-5.